A production supervisor at a machine shop walks into the day's first meeting and wants yesterday's numbers already written up. She asks her IT contact whether any part of the plant's Claude setup is meant to do that work while everyone is asleep.

One part is. Claude for Manufacturing, a plugin in Anthropic's claude-plugins-official GitHub repository, has exactly one scheduled chain, called Chain 3. It rewrites the morning production report overnight so that the report exists before anyone asks for it. The plugin's scheduling document, `shared/scheduling.md`, calls this the plugin's clearest demonstration of its own concept.

Overnight describes the intended cadence. The plugin does not start the run itself, so her plant has to supply something that wakes a Claude session, such as cron or Task Scheduler. No other chain in the plugin is scheduled.